An infrastructure planner at a regional grocery cooperative is sorting the team's environments into those on Anthropic's side and those the team hosts itself, and wants to know how much detail Terraform shows for each kind. In the Anthropic Terraform provider's `anthropic_beta_environments` data source, every entry in `items` has a `config` attribute, which is either Anthropic Cloud or self-hosted. The two kinds appear as the nested attributes `cloud` and `self_hosted`.

The detail differs between them. The `cloud` block contains `networking`, the network configuration policy, and `packages`, the package manager configuration. The `self_hosted` schema lists no attributes, so there are no further fields to read beneath it.

```hcl
output "configs" {
  value = { for e in data.anthropic_beta_environments.all.items : e.id => {
    cloud       = e.config.cloud
    self_hosted = e.config.self_hosted
  } }
}
```